Traffic separation is the step that lets a company on Claude offer zero data retention (ZDR) to some of its customers (end customers) and not others. For the models that its ZDR terms cover, the company sorts requests into two groups:

* **Eligible end customers:** their requests get ZDR.
* **End customers who aren't eligible:** their requests get standard data retention.

One way to build the split is to give each group its own workspace.